**Q: Am I right that in crm-autopilot's log-call example the deal is picked up from the attendee who's already in HubSpot?**

That's correct. The log-call example for the crm-autopilot skill, in Anthropic's small-business plugin, resolves the deal through the existing attendee contact. In the made-up scenario, looking up `sarah.lin@acme.com` finds Sarah Lin, who is already a HubSpot contact on the Acme Q2 Expansion deal. That deal is her only open deal, so the match is unambiguous and the call is logged there. The other external attendee, Ben Rivera, isn't in HubSpot at the start; his contact is created and associated to the same deal. The clean match depends on that single-open-deal condition, which the scenario sets up.